**Q: In a GTK renderer for Zoom raw video, the frame callback writes the RGB buffer and the draw handler reads it. Am I right that the plugin's example locks in both places?**

You are. `GtkVideoRenderer`, the GTK example in the Zoom plugin's Video SDK Linux guide, has a `std::mutex` member guarding the shared RGB buffer. Both `onRawDataFrameReceived` and the draw handler take it with `std::lock_guard<std::mutex> lock(mutex_);`.

The handler is attached in the constructor, where `g_signal_connect` hooks the drawing area's `"draw"` signal to a static callback. That callback forwards to the member function `on_draw`:

```cpp
g_signal_connect(drawing_area_, "draw", G_CALLBACK(on_draw_static), this);

static gboolean on_draw_static(GtkWidget* widget, cairo_t* cr, gpointer user_data) {
    return ((GtkVideoRenderer*)user_data)->on_draw(widget, cr);
}
```